**What `schema_enforcement_failed` asks your code to do first**

`schema_enforcement_failed` is the stop reason with which Claude models later than Claude 5.5 can report that a structured outputs response missed its JSON schema. Recovery begins by discarding that response. In practice, discarding has two parts on the Claude API: any tool calls that the response contains go unexecuted, and the response itself never gets appended to the conversation history. Resending the request and the other recovery steps come after this one.